**Q: Our eval imports the same request builder that serves customers. For the three-arm preserved-thinking experiment, can I just add `drop_block` there?**

Keep it out of that shared builder. In the three-arm experiment for a Claude API preserved-thinking migration, `drop_block` goes in the eval runner's configuration and never in production code. The setting makes the API drop thinking blocks invalidated by edits to earlier turns, where `error` would fail the request, on models with the check such as Claude Sonnet 5.5 and Claude Fable 5.2. Two arms need it: Arm 2, which runs your harness as it stands today, and Arm 3, which runs it after your fixes. Apply it from the runner's config for both. Arm 1 is your existing score and involves no run.